Routing a request to the right workspace, either the one with zero data retention (ZDR) or the one with 30-day retention, depends on the platform. On Claude Platform on AWS and Claude Models on Google Cloud (Anthropic managed), the request itself names the workspace. On the Claude API, a workload that uses both workspaces needs a credential for each one, and a service account's federated token is one such credential.